`deletion_protection` and `enabled` sit at different levels of the Terraform resource for a Claude Tag Slack channel. Removal takes two applies, and the first one sets both to `false`: `deletion_protection` directly on the resource, `enabled` within `settings`.

```hcl
resource "anthropic_beta_claude_tag_slack_channel" "incidents" {
  slack = {
    workspace_id = "T01ABCD2EFG"
    channel_id   = "C0123456789"
  }

  deletion_protection = false

  settings = {
    enabled = false
    # keep the channel's other settings here
  }
}
```

Under a restricted compliance configuration, change only `deletion_protection` and leave `enabled` alone. The removal performed by the second apply is irreversible. The Claude Tag API behind this resource is in beta for Claude Enterprise organizations only.